The `capabilities/summarization` directory of the GitHub repository anthropics/claude-cookbooks holds the "Summarization with Claude" guide. Its README lists three items:

- `guide.ipynb`, the main tutorial notebook
- `data/`, a folder of data files for examples and testing
- `evaluation/`, a folder of evaluation scripts

The notebook carries the tutorial itself, while the two folders supply the data and the scripts for evaluation.